**Web search and web fetch server tools by platform**

The web search server tool is generally available on the Claude API, Claude Platform on AWS, Google Cloud Vertex AI and Microsoft Foundry, and is not supported on Amazon Bedrock. Vertex AI has only the basic `web_search_20250305`, without `_20260209` dynamic filtering, and Foundry Hosted on Azure deployments are also limited to that basic version. Web fetch is GA on the Claude API, Claude Platform on AWS and Foundry, is absent on Bedrock and Vertex AI, and offers only basic `web_fetch_20250910` on Foundry Hosted on Azure.